**What are my options for posting a recurring alert into Zoom Team Chat on a schedule?**

The scheduled alerts example in the team-chat skill of the Zoom plugin describes two common approaches. The Zoom plugin is a partner-built Claude plugin in Anthropic's knowledge-work-plugins GitHub repository, meant for planning, building and debugging Zoom integrations.

One approach uses the Team Chat API, which sends the alert as a user. The other uses the Chatbot API, which sends it as a bot. Both start from a cron trigger, meaning a job that runs on a timed schedule. They differ in whose identity the alert carries, in the kind of token the job obtains, and in what gets sent: a channel message on the user path, a message card on the bot path.